**This key is saved unencrypted on this computer.** is the message that the configuration window of Claude Desktop on third-party (3P) shows under a saved API key on a device with no secure storage that the app can use. Linux without GNOME Keyring or KWallet is one such device. There the app can't encrypt the key, so the key stays unencrypted.